The `#:package Anthropic@*` directive belongs to .NET file-based-app syntax, and a standard C# console project for the Claude API has no use for it. Two setup commands already supply the `.csproj` and the reference to the Anthropic C# SDK package:

```bash
dotnet new console
dotnet add package Anthropic
```

After that, the code is written in `Program.cs` and started with `dotnet run`. Adding the directive anyway is harmful: compiled via the existing `.csproj`, the file fails with `CS1024: Preprocessor directive expected`.